**Q: Our reviewers keep asking where they log in to see Safety Cases. We're an EFS platform on Amazon Bedrock. What do I tell them?**

Point them at the bucket. On Amazon Bedrock, Enterprise Frontier Safeguards (EFS) Safety Cases come only as files, so any other delivery route described for Claude Platform doesn't apply. When automated review finds possible misuse, a Case file listing the flagged transcripts appears in the bucket under `review-cases/`.

Whoever holds the bucket reads the transcripts, investigates, and saves a response as `review-responses/CASE_ID.json` (with the Case's ID as `CASE_ID`) within 7 calendar days of the Case's arrival. If an end customer's Cases go unanswered and Anthropic can't reach you, that customer might lose access to the models EFS covers.